**Last night our Access Transparency checker met a checkpoint signature with a key hash it had never seen. It loads its keys from a local file. What should it have done?**

It should have called `GET /v1/compliance/transparency_log/keys` again. A checkpoint is the signed statement of the transparency log's size and root hash, and each signature on it begins with a 4-byte `key_hash` that selects the verifying key. A verifier holding the key set locally re-reads that Compliance API endpoint whenever it meets a `key_hash` missing from its copy. The other accepted design skips the local copy and fetches the key set on every run. Either way, a key absent from Anthropic's published key fingerprints is not legitimate, whatever the endpoint returns. The transparency log is in beta.